**A cleanup step that triggers a 400 error**

Some conversation stores tidy up by dropping one-turn reminders that have expired, or by updating their text. With a Claude model that has preserved thinking, either edit alters an earlier message, so thinking produced after it becomes invalid and the Claude API can reject the request. Resend every reminder as first written, cleared or not, unless it contains something that has to be deleted, such as a secret or personal data. The rule covers turn-scoped system messages, those marked `clear_at: "next_user_message"` under the beta header `mid-conversation-system-clear-at-2026-08-21`.